**Which platform the demo agent's image targets**

Anyone building the agent's Docker image for a new AWS account or GitHub repository targets the `linux/arm64` platform, stated explicitly on the command line. That is the instruction in the new-fork checklist of the Long-Horizon Coding Agent demo, the archived Anthropic project made for AWS re:Invent 2025. The build step sits between the ECR login and the push, and it reads `docker build --platform linux/arm64 -t <ECR_URI>:latest .`, with `<ECR_URI>` replaced by the ECR repository URI. The platform is selected by the flag `--platform linux/arm64`.